Review, approval, and execution stay with a human pod on JAKALA's major client accounts, while agents flag anomalies and propose actions. Their data comes through MCP connections to two places: the client's ad accounts and JAKALA's geo-intelligence engine. The network's specialisms are search and shopping, programmatic, social platforms, creative-asset diagnostics, and incrementality reads. Amedeo Guffanti of JAKALA said in Anthropic's case study that these agents do not replace planners but "turn every planner into a senior planner." JAKALA calls them Performance Agents.